An amateur football league generates match recaps with Claude from three places: a Python stats job, a TypeScript web app and a Ruby admin panel. The volunteer who maintains them keeps three separate cheat sheets for error handling.

One sheet is enough, because these three Anthropic SDKs give their per-status exception classes the same names:

| Failure | Class |
|---|---|
| 400 | `BadRequestError` |
| 401 | `AuthenticationError` |
| 403 | `PermissionDeniedError` |
| 404 | `NotFoundError` |
| 422 | `UnprocessableEntityError` |
| 429 | `RateLimitError` |
| >=500 | `InternalServerError` |
| network | `APIConnectionError` |

The prefix is what changes. A 403 from the Claude API is `anthropic.PermissionDeniedError` in Python, `Anthropic.PermissionDeniedError` in TypeScript and `Anthropic::Errors::PermissionDeniedError` in Ruby. Base classes need a separate note, since all three have `APIError` but only Python and Ruby have `APIStatusError`.